doc-extract, the document-to-text skill in the Claude for Healthcare plugin, needs a one-time setup run from its own skill directory:

```bash
cd <this skill dir> && bun install
```

The install pulls two npm packages. The first is liteparse (`@llamaindex/liteparse`), which provides the `lit` bin and handles PDF, DOCX, XLSX and PPTX files, with OCR (optical character recognition) included. The second is rtf-to-text, which handles RTF files.